Running a plugin evaluation in Claude Code without certain built-in tools, for example without the Agent tool, became possible in version 2.1.299, released October 14, 2026. Two options on `claude plugin eval` handle it: an eval case can carry the `disallowed_tools` field, or the command itself can take the `--disallow-tools` flag.